Structured outputs, the Claude Platform feature that makes responses follow a schema, are supported on these models, grouped by family:

- Fable: `claude-fable-5-2`, `claude-fable-5-1`, `claude-fable-5`
- Mythos: `claude-mythos-5-2`, `claude-mythos-5-1`, `claude-mythos-5`, `claude-mythos-preview`
- Opus: `claude-opus-5-6`, `claude-opus-5-5`, `claude-opus-5`, `claude-opus-4-8`, `claude-opus-4-7`, `claude-opus-4-6`, `claude-opus-4-5-20251101`
- Sonnet: `claude-sonnet-5-6`, `claude-sonnet-5-5`, `claude-sonnet-5`, `claude-sonnet-4-6`
- Haiku: `claude-haiku-5-5`, `claude-haiku-4-5-20251001`

The list contains 20 model IDs in total, spread over five families.